**Adding an Agent Skill to a plugin**

Adding a skill to a Claude Code plugin means creating one folder per skill. A plugin with two skills has two subdirectories under `skills/`, and neither skill is a loose file placed directly in `skills/`. For a skill folder called `my-skill`, the path from the plugin root is `skills/my-skill/`. The file that each of these folders must contain is named `SKILL.md`.

```text
my-plugin/
└── skills/
    ├── greet/
    │   └── SKILL.md
    └── my-skill/
        └── SKILL.md
```